Two engineers at a weather-data startup disagree about where their analysis agent should do its work. One is tired of maintaining machines. The other has spare servers in a rack and would like to use them.

In Claude Managed Agents (beta), this decision lives in the **environment**, which is the configuration for where sessions run. A session is a running agent instance performing a task. The environment can point to one of two places:

- an Anthropic-managed cloud sandbox, or
- a self-hosted sandbox on your own infrastructure.

The first suits the engineer who wants Anthropic to manage the sandbox, and the second puts it on the startup's servers. The environment is a separate concept from the agent, which covers the model, system prompt, tools, MCP servers and skills. In the usual order they create the agent, set up the environment, and then start a session within it.